An insurance developer wants one-line claim decisions from the Claude API. He lowered `max_tokens` to force brevity, and now the answers break off mid-sentence. The model never sees that value, so a response that reaches it is simply cut off with `stop_reason="max_tokens"`.

The fix belongs in the prompt. He leaves `max_tokens` generous as a backstop and describes exactly what a complete answer looks like, with a filled-in sample. In Anthropic's Python SDK, the user message content for a `claim` dictionary reads:

```python
content = (
    f"Claim {claim['id']}: {claim['summary']}\n\n"
    "Respond with exactly one line and nothing else:\n"
    "DECISION: <APPROVE|DENY|SUPERVISOR|FRAUD> | AMOUNT: $<n> | REASON: <≤20 words>\n"
    "Example — DECISION: APPROVE | AMOUNT: $3700 | REASON: covered collision, "
    "clean history, within authority."
)
```

He sends this with `max_tokens=4096`. The template and its example set the visible length, while the ceiling catches only the occasional runaway job.